For quarter-end review, an accountant wants a spreadsheet of how one period's transactions map to accounts. In the TRES Finance plugin's tres-erp-rule-suggestions skill, that file is the presync report, and Claude triggers it through the tres-finance MCP server with a GraphQL `transaction` query:

```graphql
query {
  transaction(
    timestamp_Gte: $startDate
    timestamp_Lte: $endDate
    limit: 20
    offset: 0
    currency: "usd"
    exportName: "pre_sync_journal_<date_range>"
    exportFormat: "PRE_SYNC_JOURNAL"
    outputFormat: XLSX
    excludeSpam: true
    onlyReady: true
    applyFilterToChildren: true
    ignoreFee: false
  ) {
    __typename
  }
}
```

The export format is `PRE_SYNC_JOURNAL`, the output is an XLSX file, and the currency is `usd`. The accountant's quarter is set through `timestamp_Gte` for the start date and `timestamp_Lte` for the end date. If he later wants the organization's whole history, the skill tells Claude to omit both timestamp arguments, which produces an all-time export.